**Q: We're sending our Managed Agents worker logs to a log aggregator and would rather not write parsers for plain text lines. Is there a structured option?**

There is. The `ant` CLI worker that serves a `self_hosted` environment in Claude Managed Agents (beta) accepts a `--log-format` flag, which selects the format of its log output. If you omit the flag, the format is `text`, which is what you are seeing now. For structured log ingestion, set it to `json`:

```bash
ant beta:worker poll --log-format json
```

In this example, `ant beta:worker poll` is the command that claims work items from the environment's queue and runs each session in process.